Step 6 is the last stage of the AI code migration process that Anthropic described for Claude Code in July 2026. It compares how the program behaves in the old codebase and the new one. The files, by now translated, compiled and smoke tested, are sharded, and the test suite is run against them. Agents called "fixer agents" take the failures and review each failed test against both codebases, and adversarial reviewers then check those fixes.